**Interview question: "A user types a request into a chat app built on Claude Managed Agents. Where does each piece of work happen?"**

A strong answer names three places and follows the request through them. Claude Managed Agents is a beta feature, and the answer follows Anthropic's chat-framework quickstarts.

The first place is the front end. The chat framework renders the chat surface and displays the events that come back. It does not run the agent loop.

The second place is the managed session, a running agent instance on the server side. The session runs the agent loop, holds the transcript, runs tools in a sandbox and streams events. Work begins when the application sends a user event. Claude Managed Agents then provisions a sandbox, runs the loop, executes tools, streams events, and marks the end with `session.status_idle`. Inside the loop, the roles are split: the model configured on the agent, such as `claude-opus-5-6`, determines from the user's message which tools to use, and the platform performs the calls.

The third place is the sandbox, built according to the environment configuration, which includes networking and sandbox settings. File writes, bash commands and other tool calls execute there.

*Follow-up: "Does every tool run in the sandbox?"* No. Web search and web fetch run outside it. A careful candidate adds that the environment still affects them: with `limited` networking, the `allowed_hosts` list applies to both tools, and with no hosts listed they return no pages or search results.

*Follow-up: "Who owns the sandbox?"* That depends on the environment, which specifies either an Anthropic-managed cloud sandbox or a self-hosted sandbox on the developer's own infrastructure.